Two developers building a theater's lighting-cue assistant disagree over a whiteboard sketch. One wants to post the stage manager's request and then begin listening for replies. The other would start listening first.

For Claude Managed Agents, which is in beta under the header `managed-agents-2026-04-01`, the second developer has the right order: open the session's event stream first, then send the user message. In the Python SDK, the stream is a context manager, and the send goes inside the `with` block, ahead of the loop that reads events:

```python
with client.beta.sessions.events.stream(session_id) as stream:
    client.beta.sessions.events.send(
        session_id,
        events=[{"type": "user.message", "content": [{"type": "text", "text": "Upload the act two cues."}]}],
    )
    for event in stream:
        print(event.type)
```

`session_id` is the session's ID, which starts with `sesn_`. Later messages and tool results are sent while this stream is being read.